# Questions and Answers: Who Does What When an MCP Server Shows a Form

**Is Claude.ai an MCP client?**
In Model Context Protocol (MCP) terms, Claude.ai is a host, and so is an IDE. A host is the application that users interact with. It runs the overall experience and coordinates multiple clients.

**What is a client, then?**
Clients are the protocol-level pieces that make server connections possible. A host instantiates them to talk to particular MCP servers.

**Does one client serve several servers?**
No. One client handles one direct communication with one server.

**When a server needs structured input from the user, who builds the form?**
The client does. The mechanism is elicitation, which in protocol version 2026-07-28 has two modes, form and URL. In form mode the server asks the client to gather structured data, and it sends a schema with the request. From that schema the client constructs the input form and then checks the user's response.

**What does that schema contain?**
It arrives as `requestedSchema` in the `params` of an `elicitation/create` request and has the type `object`:

```json
{
  "type": "object",
  "properties": {
    "confirmBooking": { "type": "boolean" },
    "seatPreference": {
      "type": "string",
      "enum": ["window", "aisle", "no preference"],
      "description": "Preferred seat type for flights"
    },
    "travelInsurance": { "type": "boolean", "default": false }
  },
  "required": ["confirmBooking"]
}
```

Properties can be booleans, with or without a `default`, or strings limited by an `enum`, and they can include a `description`.

**How does the client know which fields are mandatory?**
The `required` array names them. In the schema above, the user must answer `confirmBooking`, while `seatPreference` and `travelInsurance` are not listed as required.